`compaction={"type": "summarize"}` in the Claude Python SDK (beta) summarizes the messages passed in the request. Here, on Claude Fable 5.1, only the first turn is passed, so the second is kept with its thinking. `history` holds two turns made with the same model, system, betas and thinking. A `stop_reason` of `"compaction"` confirms the summary.

```python
MODEL = "claude-fable-5-1"
BETAS = ["compact-2026-09-04", "thinking-binding-controls-2026-08-01"]
SYSTEM = "You help plan a recipe app's release. Keep answers short."
THINKING = {
    "type": "adaptive",
    "block_binding": {"prefix_mismatch_behavior": "error"},
}

summary = client.beta.messages.create(
    model=MODEL,
    max_tokens=16000,
    system=SYSTEM,
    betas=BETAS,
    thinking=THINKING,
    messages=history[:2],
    compaction={"type": "summarize"},
)
if summary.stop_reason != "compaction":
    raise SystemExit(f"No summary: {summary.stop_reason}")

history = [
    {"role": "assistant", "content": summary.content},
    *history[2:],
    {"role": "user", "content": "Which day should the release go out?"},
]
third = client.beta.messages.create(
    model=MODEL,
    max_tokens=8192,
    system=SYSTEM,
    betas=BETAS,
    thinking=THINKING,
    messages=history,
)
print(f"Dropped thinking blocks: {len(third.input_transformations or [])}")
```